`allowed_callers` sits on an individual tool definition in a Claude API request and specifies which contexts can call that tool. For programmatic tool calling, in which Claude invokes tools from code in a code execution container, set it as follows:

```json
"allowed_callers": ["code_execution_20260120"]
```

That value makes the tool callable from within code execution. When the field is omitted, the default is `["direct"]`. The field guides Claude strongly but is not a hard API-level block on direct calls, so it should not serve as a security boundary.